**How Sett evaluated models for creative coding, step by step**

Sett makes playable ads, interactive mini-games that mobile game studios run to acquire users. Anthropic's case study describes how the company chose Claude and measured the result, with Opus 4.5 as the core model in its architecture.

1. **Measure the human work left over.** Sett developed an internal metric called the "Last Mile," which records how much human work remains after AI has completed its portion of a task.

2. **Compare candidates on that metric.** Sett tested Claude against other leading models. CTO and Co-Founder Yoni Blumenfeld reported the outcome: "Our 'Last Mile' metric confirmed that Claude's output required the least amount of refinement to reach a finished state."

3. **Break the task into parts.** After choosing Claude, Sett invested significant effort in evaluation systems. It divided the complex creative task into component sub-evaluations and measured performance stage by stage.

4. **Compare against the old baseline.** Before Claude was part of Sett's agentic system, one playable ad took about a month of human planning, design, creative coding and iteration, and the last-mile work for an ad was about one week. With Claude as the core model, that week fell to 75 minutes. Sett also cut by 50% the refinement needed within its agentic system to bring AI output to production-ready quality.

5. **Keep a person in the process.** Sett's system still requires a human in the loop to QA and polish output for maximum production quality. The case study attributes the smaller amount of refinement to Claude's higher-quality output.